**Q: My plugin points at a remote MCP server that I run myself. Submitting the plugin to Anthropic's directory covers the server too, right?**

No, you submit both, as two separate submissions. In the developer portal at claude.ai/directory/manage, select **Submit new**, and the portal asks **What would you like to submit?** Choose **Plugin bundle** for the plugin. For the server, if you haven't submitted it yet, make another submission with the **MCP connector** option, which lists one remote MCP server as its own connector in the directory. The rule applies when the plugin references a remote MCP server that you built or run.